Reviewing a teammate's pull request at an online education company, Farah sees that it sets up trace export with only an address and a workspace choice. She asks whether something is missing, since nothing configures the traces themselves.

Nothing required is missing. In the Anthropic Terraform provider, the `anthropic_telemetry_destination` resource has an optional `traces` argument that holds the settings for the traces the destination receives. When `traces` is left out, every one of those settings takes its default. The documented example omits it:

```terraform
resource "anthropic_telemetry_destination" "example_telemetry_destination" {
  endpoint_url = "https://gateway.example.com"
  workspaces   = { all = {} }
}
```

The team would add `traces` to change a setting. One such case is a collector that takes traces on a path other than the `/v1/traces` the API appends, which calls for `traces.endpoint_url`.